`ghcr.io` is one of the Anthropic and GitHub hosts where a Claude Tag allow entry has an extra side effect: Agent Proxy strips an `Authorization` header that Claude sets itself. This happens for some such hosts, not all hosts. The more general effect applies to any host that an allow entry (a Bundle rule that lets requests through) names. Agent Proxy decrypts requests to it, which breaks client certificates and certificate pinning, so some tools can fail. Domain entries are managed through the Claude Tag API, a beta available only to Claude Enterprise organizations.